**Q: I've used planning frameworks before. My understanding is that Decision Tree Navigation in the bio-research plugin leaves you with more than a diagram. True?**

True. The output of the Decision Tree Navigation skill in Anthropic's bio-research plugin is called a Decision Tree Map, and the diagram is one of its four parts. The map contains a visual map of your project's decision points, an update frequency schedule, criteria for each branch point (what determines which path you take), and a protocol for getting unstuck. So alongside the picture of where the project could fork, you get a schedule for revising it, rules for choosing, and steps for when work stalls.